**Thought I'd find a stop route under `/v1/sessions/...` for claimed work in a self-hosted Claude Managed Agents environment. Where is it?**

It lives under the environment. The StopWork operation stops a claimed item from a self-hosted environment's work queue, and its path takes the environment ID and the work item's ID:

```http
POST /v1/environments/{environment_id}/work/{work_id}/stop
x-api-key: <your key>
anthropic-version: 2026-10-21
anthropic-beta: managed-agents-2026-04-01
```

StopWork uses `x-api-key` authentication, as shown. Python and TypeScript expose it as `client.beta.environments.work.stop`, next to `stats` and `poller` in the same `work` group. It is meant for self-hosted environments, whose `config` is `{"type": "self_hosted"}`. Claude Managed Agents is in beta, and the SDK adds the beta header to environment calls for you.